Offline access, in the Sign in with Claude beta, is the approval a user gives that lets an app keep its access. When a user signs in and approves it, Anthropic makes a sign-in connection, the record of a lasting link between the app and the user's Claude account. The tokens from that sign-in, and from every refresh afterward, belong to the connection. Signing in without offline access creates no connection.